Investor teams in private capital, known as limited partners or LPs, monitor and analyze portfolios of fund holdings. They forecast cashflows, pace their commitments, scan look-through exposure and get ready for meetings with fund managers (GPs). One plugin in the Claude marketplace addresses all four of those tasks by working against the team's Chronograph data, and it is listed under the name Chronograph LP.